`stop.event_ids` drives a short approval loop in the Python SDK for Claude Managed Agents (beta). Here `stop` is the idle event's `stop_reason`, and the loop belongs inside the event loop of a tool confirmation handler:

```python
for event_id in stop.event_ids:
    client.beta.sessions.events.send(
        session.id,
        events=[{"type": "user.tool_confirmation", "tool_use_id": event_id, "result": "allow"}],
    )
```

Each pass allows one listed call. Use the loop only when the session has no custom tools and doesn't run in a self-hosted sandbox. A confirmation can also return a 400 error if the subagent call's own event hasn't reached the primary stream yet.